Marguerite, a computational biologist, has a rough idea for a job she wants Claude to handle routinely, but she suspects it is too broad. She'd like a second opinion before anything gets written.

She can ask Claude to help scope a skill, the written instructions Claude opens when a job matches them, while telling it to hold off on building. Claude Academy's AI Fluency for Scientists (beta) course gives this prompt:

```
I want to make a skill. Here is what I want it to do: [the skill you want]

Help me scope it, so that it is useful, a good use of what you can do, and verifiable. Don't make the skill yet.
```

A sentence or two describing the job is enough. Claude's reply is advice. Marguerite knows her own work better than Claude does, so she should push back on any suggestion she disagrees with.